**Q: I have a service account ID and want to see which workspaces it belongs to. What's the call in Go?**

Use `client.Beta.Organization.ServiceAccounts.Workspaces.List`, a beta method in the Anthropic Go SDK. It lists a service account's workspace memberships by calling GET /v1/organizations/service_accounts/{service_account_id}/workspaces.

Pass a context, the service account ID as a string, and an `anthropic.BetaOrganizationServiceAccountWorkspaceListParams` value:

```go
// params is an anthropic.BetaOrganizationServiceAccountWorkspaceListParams
page, err := client.Beta.Organization.ServiceAccounts.Workspaces.List(ctx, serviceAccountID, params)
```

The result is `*pagination.PageCursor[anthropic.BetaServiceAccountWorkspaceMember]`. Each item in the page therefore has the membership type `anthropic.BetaServiceAccountWorkspaceMember`, the same type that `ServiceAccounts.Workspaces.Add` returns a pointer to when you add a service account to a workspace.